**Q: Help me read `usage` on a request that continues a paused turn. Where does Claude's previous text land?**

On the input side. With Resumable Messages, which is in beta, the earlier output that the model sees on a resuming request is billed as input. How it is counted depends on the state of each block:

- **The incomplete block**, the one left unfinished, counts toward `input_tokens`.
- **Complete blocks up to a cache breakpoint** count as cache writes or cache reads when you use prompt caching.

That earlier text does not count toward `output_tokens` a second time, since no output is counted there twice. So a resuming request carries an input charge for text that an earlier request already generated.